**I've always treated a failed validation run as free data for the next tuning pass. Does that apply when cutting costs on a Claude app?**

It doesn't apply to the final run. In an eval-driven cost-reduction search for a Claude app, the closing check is the joint confirm, an eval run that tests the selected configuration as a whole against its gates (the pass criteria). If it fails those gates, write an honest report of the best gated configuration and stop there. The confirm data must not become the starting point for another search, so don't mine the failed run for new prompt variants or other model and effort pairings to try. The rule has only two outcomes: a pass means the configuration ships, and a fail means you report what held up.